The ID prefixes `ekey_` and `estrg_` mark the two kinds of resource behind key and storage events in Claude Platform organization webhooks (beta). An ID that starts with `ekey_` belongs to an external key, the Admin API's term for a customer-managed encryption key (CMEK), and appears in `data.id` of `external_key.failed` and `external_key.recovered`. An ID that starts with `estrg_` belongs to External Storage, the Admin API's term for a customer-owned storage bucket, and appears in `data.id` of `external_storage.failed` and `external_storage.recovered`.